Tomasz, a game developer, types `/fast` in Claude Code, sees a dialog open, and wonders which key flips the setting it shows. The answer is Tab. In the `/fast` dialog, the keybinding action `confirm:nextField` turns fast mode on or off, and Tab is its default key. The name suggests moving between fields, so it is easy to overlook when scanning for a toggle.

The action lives in the `Confirmation` context, the set of bindings for permission and confirmation dialogs. To give it another key, Tomasz opens `~/.claude/keybindings.json` with `/keybindings` and writes:

```json
{
  "bindings": [
    {
      "context": "Confirmation",
      "bindings": {
        "ctrl+e": "confirm:nextField"
      }
    }
  ]
}
```

From the main chat input, a separate action, `chat:fastMode` (Meta+O by default), toggles fast mode.